A travel agency's itinerary builder shows agents a small footer after each answer, such as "1 web lookup used". To fill it, the developer keeps a counter that increments on certain words in the reply, and the figure is often wrong.

The Messages API reports the number directly when a streamed request uses the web search tool. The final `message_delta` event, which comes just before `message_stop`, has a `usage` object with `server_tool_use.web_search_requests`. From a `claude-opus-5-6` stream:

```sse
event: message_delta
data: {"type":"message_delta","delta":{"stop_reason":"end_turn","stop_sequence":null},"usage":{"input_tokens":10682,"cache_creation_input_tokens":0,"cache_read_input_tokens":0,"output_tokens":510,"server_tool_use":{"web_search_requests":1}}}
```

Here one search ran. The same object carries `input_tokens`, `cache_creation_input_tokens`, `cache_read_input_tokens` and `output_tokens`, so the footer can take its search count and its token figures from a single event once the answer is complete.